**`externalKeys.*` routes depart from the default audit log type**

The five routes authorized by the `externalKeys.*` permissions, all under `/v1/organizations/external_keys`, are an exception to the usual logging on Claude Models on Google Cloud (Anthropic managed). The `claude.googleapis.com` service has two audit log types, Data Access and Admin Activity, and most routes use Data Access. Google Cloud places these encryption key registration routes in Admin Activity audit logs instead. The rule covers the whole group, including the `GET` routes that read and list registrations.